# Symptom: marketplace validation says a repository you can open is not found

**What you see.** Using the Plugins API in a Claude Enterprise organization, you call `validate_repository` on a repository that loads in your browser. The report says it was not found, or carries the code `marketplace_repo_sign_in_required`. When the source cannot be read, `manifest_error` and `manifest_error_code` are set and `total_plugin_count`, the number of plugins that `marketplace.json` declares, is `0`.

**Cause.** `validate_repository` reads anonymously and is meant for public GitHub repositories, so a private one is reported as not found.

**Fix.** Zip the marketplace directory and send it to `POST /v1/organizations/plugin_marketplaces/validate_archive`, the endpoint for private repositories and for those hosted elsewhere. Like `validate_repository`, it connects and stores nothing. With the Python SDK:

```python
client = anthropic.Anthropic()

with open("marketplace.zip", "rb") as archive:
    report = client.organization.plugin_marketplaces.validate_archive(archive=archive)

print(f"total_plugin_count: {report.total_plugin_count}")
```

The `.zip` can be at most 32 MB and must use DEFLATE or STORE compression. Its contents may sit at the root or inside one wrapping folder, the layout of a Git host's download. The request is `multipart/form-data` whose only part is `archive`, a file part with a file name.

**If `manifest_error` is still set.** The field also covers a `marketplace.json` that is missing, malformed or over a limit.

**What the archive does not fix.** A plugin whose source is on GitHub but outside the repository is read anonymously by both endpoints, so a private source there is still reported as not found or as needing sign-in. A source on a non-GitHub host is never fetched; that plugin normally gets a `marketplace_validate_source_not_checked` warning and is checked at actual synchronization.